**Q: My worry with canned replies is sending one when the matter needs real attention. I've heard the templates in Anthropic's Legal Productivity Plugin account for that, and that we can adjust its risk scoring. Correct?**

Correct on both points. Response templates, which your team defines for common inquiries, include built-in escalation triggers for situations that should not use a templated response. They also support variable substitution. The `/respond [inquiry-type]` command generates replies from these configured templates. On the risk side, the plugin's risk assessment matrix can be customized to match your organization's risk appetite and its classification scheme. Templates and the risk framework are two of the plugin's customization areas, alongside the contract playbook in `legal.local.md`.